`/review <pr>`, Claude Code's command for reviewing a pull request, changed engines twice in two weeks. Version 2.1.186 (June 22, 2026) switched it to the same review engine as `/code-review medium`. Version 2.1.202 (July 6, 2026) changed it back to a fast single-pass review and directed users to `/code-review <level> <pr#>` for the multi-agent review at a chosen effort level.